After a merger, a fitness-studio booking company owns three installs of the tunnel stack for its Claude Enterprise MCP tunnels, all on release 3.0.0 or later. A developer writing an inventory needs to know which file to read on each one to identify its certificate authority (CA).

The CA certificate to fingerprint depends on the install:

- **Helm:** the `ca.crt` key of the `mcp-tunnel` Kubernetes secret. An install with another name uses that name.
- **Docker Compose:** `data/ca.crt` in the deployment directory, on the first host if hosts were added.
- **Your own server certificate:** the `ca.crt` of the CA that signed the install's deployed `tls.crt`, which might not be the newest CA.

The third case applies on any deployment, so a Helm or Docker Compose install serving the company's own certificate follows it. On a release before 3.0.0, the Anthropic account team supplies the fingerprint.